# Decision guide: how to empty or replace a field on a Bedrock agent

The beta Update Agent endpoint for Claude Managed Agents on Amazon Bedrock handles removal differently from field to field. Find the goal below to see what to send.

| Goal | What to send |
|---|---|
| Remove all MCP servers | `mcp_servers` as an empty array or `null` |
| Remove all skill folders | `skills` as an empty array or null |
| Remove multiagent orchestration | `multiagent` as null |
| Remove all metadata | each metadata key set to null |
| Remove the model or the name | not possible |

**Replacing MCP servers.** The `mcp_servers` list is swapped out in full. It takes at most 20 servers, their names must be unique, and each needs an `mcp_toolset` that references it in the agent's resulting `tools`. A server without such a reference is rejected.

**Replacing skills.** Each entry of `skills` is a folder of skills, seen in a response as `{"path": "/workspace/skills", "type": "sandbox_path"}`. The list sent becomes the whole list, with a ceiling of 20.

**Replacing orchestration.** A new `multiagent` configuration supersedes the old one entirely. Amazon Bedrock accepts only the `coordinator` type and answers any other with a 400 error.

**Emptying metadata.** Null for the entire `metadata` field is the wrong tool. It clears nothing: the null is either ignored, or the request fails with a 400 error and nothing is saved.

**Changing model or name.** Neither can be cleared, and both survive when omitted. A new `model` fully replaces the old one, and a new `name` must be non-empty, from 1 to 256 characters.